**The Resolved group in a Claude Code project**

**Resolved** is the group in the Overview pane's **Threads** tab that holds threads marked done. A thread, the session Claude starts for one task in a project, gets there in one of three ways. You can mark it done from the thread's menu. Claude can mark it done once you've taken the last step, such as merging its pull request. It is also marked done automatically after a week with no activity. The same thread menu lets you reopen it. Projects are in public beta on Pro, Max, Ultra, Team, and Enterprise plans.